A crawl sweep for privacy policy drift cannot run until an outputs folder path has been provided, and the way to provide it is to run `/privacy-legal:cold-start-interview`. The sign of an unfinished setup is `[PLACEHOLDER]` remaining under `## Outputs` in the config CLAUDE.md. In that state Claude reports "Outputs aren't configured yet" and can still compare a described plan with the current policy as a direct query. This fallback is written into policy-monitor, a skill of Anthropic's privacy-legal plugin.